A developer is adding a cleanup button to an internal admin portal for a travel company's Claude Enterprise organization. The mockup removes a claude.ai chat and then offers an "Undo" link for a few minutes.

The Compliance API cannot back that link. Every successful delete is permanent, and there is no recovery window. A chat removed with the Delete chat endpoint cannot be restored, and it stops appearing in list responses afterward. The portal should ask for confirmation before sending the request.

Permanence does not imply completeness, either: a delete does not always remove all related content. Deleting a chat, for example, leaves the code artifacts that Claude created in it, which are removed with Delete code artifact. The success message should avoid promising that everything connected to the chat is gone.